**`request_id` on Cowork's `tool_decision` event**

`request_id` holds the API request identifier of the model response that contained the tool call being decided. It appears on `tool_decision`, the OpenTelemetry event that Cowork logs for a tool permission decision on Team and Enterprise plans. The attribute is absent when that response has no request ID, or when no model response contained the call. Claude Desktop 4.16336.0 and later send it.